A operations lead at a logistics company is writing a short internal guide for colleagues who handle shipping paperwork in Claude Desktop. She wants to list exactly which functions their document extension offers, with the names spelled correctly so that colleagues recognize them.

The extension is Nutrient DWS, a local Claude Desktop extension that runs as a stdio MCP server and is used to process, sign, redact, and transform documents with Nutrient. Its Claude marketplace listing names five tools:

- `document_processor`
- `document_signer`
- `ai_redactor`
- `check_credits`
- `sandbox_file_tree`

All five names are lowercase with underscores between the words. Her guide can copy the list as it stands and state that Nutrient DWS provides five tools in total. She adds a note that the extension reads its files from a sandbox directory, a folder that the user selects.